**Q: I've run engineering teams for years, and I assumed "sprint throughput" and "time-to-completion" were two names for one agentic coding metric. Are they?**

No, Anthropic's guide "Scaling agentic coding across your organization" lists them as separate measures. Sprint throughput is the approach of teams with mature DevOps practices, which correlate agentic coding adoption with feature delivery speed. Time-to-completion tracks how long standard tasks take before and after adoption. The first is a correlation between adoption and how fast features are delivered, and the guide ties it specifically to teams whose DevOps practices are mature. The second is a before-and-after comparison of the duration of standard tasks. Both are among the six ways the guide says teams measure agentic coding's impact.